Priya runs a small travel agency and is writing a Python chatbot that looks up flights and hotels through an MCP (Model Context Protocol) server. To keep the history tidy, she saved only the text of Claude's replies and sent each lookup result as its own message. The Messages API now refuses her second request.

The Python client from the MCP "Build an MCP client" tutorial (2026-07-28 version, Python MCP SDK 2.4.0 or higher) avoids this in its `process_query` method, which loops while Claude asks for tools. On every turn it replays the assistant message exactly as returned, including the thinking blocks that `claude-haiku-5-5` may produce, and answers all `tool_use` blocks (Claude's tool requests) in one user message. The Messages API rejects a conversation where those two do not line up.

```python
self.messages.append({"role": "assistant", "content": response.content})
self.messages.append({"role": "user", "content": tool_results})
```